# An agent for a permit portal that has no API

A construction-software developer needs permit statuses from a county website that offers only forms and buttons. She already wraps Playwright in her own class, and no provider's ready-made driver suits her setup.

Claude's browser use tool fits, through the browser toolset class that is in beta in the Anthropic Python and TypeScript SDKs. The driver is the code that operates the browser, and writing one is the advanced route. She subclasses `BetaAbstractBrowserToolset20260801`, implements member methods such as `navigate`, `screenshot` and `left_click`, and adds the browser state report that every driver needs (`_browser_state` in Python, `browserState` in TypeScript). Each method hands the real work to her wrapper, here called `backend`. In Python the class begins like this:

```python
from anthropic.tools.browser import BetaAbstractBrowserToolset20260801

class MyBrowser(BetaAbstractBrowserToolset20260801):
    def __init__(self, backend, **options):
        super().__init__(**options)
        self.backend = backend
```